Viktor, a long-haul cyclist, wonders whether Claude can see more than his step count. In the Claude iOS app, health features (beta, US only, on Pro, Max and Ultra plans) read six types of Apple Health data with his permission:

- Activity: steps, distance, flights climbed, active calories, exercise minutes, move and stand hours.
- Workouts: type, duration, distance, heart rate data, calories burned.
- Vitals: heart rate, resting heart rate, heart rate variability (HRV), blood pressure, respiratory rate, blood oxygen.
- Body measurements: weight, height, body mass index, body fat percentage.
- Sleep: total sleep time, stages, time in bed, efficiency.
- Nutrition: calories consumed, macronutrients, water intake, and micronutrients if tracked.

He can therefore ask about rides alongside sleep or HRV. Claude cannot write or modify these entries. It is not a medical device and gives no medical guidance, so Viktor should always consult a licensed professional.